Three results come back when a birdwatching app's developer tests one packaged routine that downloads a species checklist. It works in her terminal with Claude Code, fails from her backend on the Claude API, and behaves differently for two testers on claude.ai.

The routine is an Agent Skill, and network access for Skills is set by the surface:

- **Claude API:** none. Skills cannot make external API calls or access the internet.
- **Claude Code:** full, the same as any other program on the user's computer.
- **claude.ai:** full, partial or none, depending on user or admin settings.

All three observations match these rules. For the backend, she can bundle the checklist in the Skill as a resource file so no download is needed. Custom Skills do not sync across surfaces, so each copy is managed separately.